A scientist studying wound healing wants to know which kinds of cells tend to appear near one another in her tissue sample. She has run DestVI, which estimates cell type proportions per spot, and has labeled each spot with its highest-proportion type in `obs['dominant_type']`. For spatial cell type interactions, the scvi-tools skill of Anthropic's Bio-Research plugin, published in anthropics/knowledge-work-plugins, uses squidpy in its spatial transcriptomics reference. It builds a neighbor graph with `sq.gr.spatial_neighbors`, runs co-occurrence analysis with `cluster_key='dominant_type'`, since the analysis works on cell type assignments, and plots the result with `sq.pl.co_occurrence`.

```python
sq.gr.spatial_neighbors(adata_spatial)
sq.gr.co_occurrence(adata_spatial, cluster_key='dominant_type')
sq.pl.co_occurrence(adata_spatial, cluster_key='dominant_type')
```